Hana's pipeline job has an identity token from GitLab, but she can't see how Google's auth libraries would find it. Claude Code for GitLab CI/CD (beta, maintained by GitLab) solves this on Google Cloud's Agent Platform with two files in `before_script`: the OIDC token itself, and a Workload Identity Federation credential configuration whose `credential_source` entry tells those libraries which file to read the token from.

```yaml
- printf "%s" "$GITLAB_OIDC_TOKEN" > /tmp/oidc_token
- |
  cat > /tmp/cred.json <<EOF
  {
    "type": "external_account",
    "audience": "//iam.googleapis.com/${GCP_WORKLOAD_IDENTITY_PROVIDER}",
    "subject_token_type": "urn:ietf:params:oauth:token-type:jwt",
    "token_url": "https://sts.googleapis.com/v1/token",
    "credential_source": {
      "file": "/tmp/oidc_token"
    },
    "service_account_impersonation_url": "https://iamcredentials.googleapis.com/v1/projects/-/serviceAccounts/${GCP_SERVICE_ACCOUNT}:generateAccessToken"
  }
  EOF
```

`GITLAB_OIDC_TOKEN` comes from the job's `id_tokens:` block. `GCP_WORKLOAD_IDENTITY_PROVIDER` is the provider resource name without the `//iam.googleapis.com/` prefix, and `GCP_SERVICE_ACCOUNT` is the email of the account to impersonate. Hana keeps the path in `printf` identical to the path under `credential_source`.